**The Cost of Manual Operations in Financial Services**

Chapter 02 of Anthropic's financial services guide to building autonomous AI agents is titled "Why financial services institutions need AI agents (now)". Its starting claim is that most financial services teams are overwhelmed by manual work at a time when customers expect more from them. In the guide's account, existing solutions fall short, and the distance between what teams have to deliver and what their current tools let them do keeps widening.

The guide describes the price of this status quo as hidden costs that compound annually, and it sorts them into three kinds. Staff are buried in repetitive tasks, customers leave for better experiences, and compliance grows more complex and more expensive.

For the first cost, the guide points to a commercial loan application. Such an application touches several systems, and people move its data between them by hand. Every handoff, the guide says, adds hours, brings in errors and frustrates both staff and customers. Repeated over thousands of transactions, the result is millions in preventable costs, together with burned-out employees whose time could go to more valuable work.

The second cost comes from how customers judge an institution. According to the guide, they measure it against every other digital experience they have: a dinner bill can be split instantly on a phone, while opening a new account takes days. Anthropic's guide treats that comparison as reasonable and says each point of friction moves customers toward competitors. Because acquiring customers is so costly, it adds, losing loyal ones to clunky processes "hits twice as hard."